**`mfa_method` on `magic_link_login_succeeded` (Compliance API)**

`mfa_method` is an optional field on the `magic_link_login_succeeded` activity from GET `/v1/compliance/activities`. It reports the second authentication factor performed during the login, if any, as "not_used", "unspecified" or null. Null means the second-factor status is not recorded on this event. That happens, for example, when authentication was delegated to an external identity provider and any second factor is invisible to Anthropic, or when the event is one step of a multistep login whose MFA (multi-factor authentication) is reported on another activity. Activities recorded before the field was introduced may lack it.